**Q: I'm about to start my first session in the Code tab of Claude Desktop and there's an "environment" picker. What am I choosing there?**

You're choosing where Claude executes and how you connect to it. The Code tab, which is Claude Code inside the Claude Desktop app, offers four options:

- **Local**: your own machine, with direct access to your files.
- **Cloud**: Anthropic-managed infrastructure by default.
- **SSH**: a remote machine that you reach over SSH.
- **WSL**: a WSL 2 distribution on your machine. This one is for Windows only.

Make the choice in the environment selector before you send your first message, along with the project folder, model and permission mode. A session is one conversation with its own chat history.